**First week writing Ruby against Claude on Bedrock. Someone handed me a "bearer token" string. Which argument does it go in?**

It goes in `api_key`. A bearer token lets you authenticate with Amazon Bedrock without AWS credentials. In Anthropic's Ruby SDK, pass it to `Anthropic::BedrockClient.new` together with `aws_region`, then call `client.messages.create` with a Bedrock model ID:

```ruby
require "anthropic"

client = Anthropic::BedrockClient.new(
  api_key: "your-bearer-token",
  aws_region: "us-west-2"
)

message = client.messages.create(
  model: "us.anthropic.claude-opus-4-6-v1",
  max_tokens: 1024,
  messages: [{role: "user", content: "Explain blocks in one sentence."}]
)
puts message.content.first.text
```

This client calls the `bedrock-runtime` endpoint. Claude Opus 4.6 and other models numbered 4.6 or lower don't support API version `2026-10-21` there. The latest SDK sends that version by default and can get a 400 error, so pin a version from before it.